**Q: We set `coworkTabEnabled` to `false` in our third-party (3P) Claude Desktop deployment and never touched `desktopHome`. That keeps Cowork off, correct?**

Not at launches after 12:00 PM PT on November 10, 2026. Claude Desktop v4.4212.0 (2026-10-29) made a breaking 3P change: at launches after that time, an unset `desktopHome` reads as `standard`. Unified Claude then opens with Cowork on, even where `coworkTabEnabled` is `false`. Your configuration matches that case exactly, because `desktopHome` is unset. Claude Desktop v4.16336.0 (2026-11-03) also deprecated `coworkTabEnabled` and named `desktopHome` as its replacement, so `desktopHome` is the setting to configure explicitly.